**Q: My Claude Agent SDK agent has done a lot of good analysis, and now I'd love to test a riskier design. But if it goes badly I want the conversation as it stands today. What do I use?**

Fork the session. Forking creates a new session whose history begins as a copy of the original's, so the agent starts the experiment with everything it already learned. The original session stays unchanged, and you can go back to it if the alternative doesn't work out.

That sets fork apart from continue and resume, which both add to the existing session. One caution: sessions hold the conversation, not the filesystem, so a fork doesn't protect your files. To revert file changes the agent makes, use file checkpointing.